The founder of a gardening subscription box lists what her new Claude agent must do: find current frost guidance, read the long regional articles in full, and tabulate planting dates. She is unsure how tools should be grouped, or whether only certain sets are allowed.

Anthropic-provided tools on Claude Platform are designed to work together. Common patterns match a tool that gathers or discovers with one that processes or acts, so they cover complementary stages of a workflow. Examples are web search + code execution, text editor + bash, and web search + web fetch.

Those pairings are starting points, not prescriptions, and can be mixed to fit the task. Her list draws on two of them:

```json
{
  "tools": [
    { "type": "web_search_20260209", "name": "web_search" },
    { "type": "web_fetch_20260209", "name": "web_fetch" },
    { "type": "code_execution_20260521", "name": "code_execution" }
  ]
}
```